**Catching common problems in an existing skill**

Vague descriptions, missing triggers and structural problems are common issues in skills written for Claude. A skill may also risk loading too often or too rarely, which Anthropic calls over-triggering and under-triggering. An author who wants these problems flagged, along with suggested test cases drawn from what the skill says it is for, can ask the skill-creator skill for a review, as Anthropic's Complete Guide to Building Skills for Claude describes.